At a university, a professor who sits on a dozen committees gets `403` from the course-planning agent server, although IT confirms that she is in the right directory group.

The university's self-hosted Claude Managed Agents server uses Microsoft Entra ID for single sign-on. Entra ID omits the `groups` claim from a token when the person belongs to many groups. Without that claim, she matches none of the `roles` entries that map groups to `admin`, `developer`, or `user`.

Two fixes exist. The first is made in Entra ID: have it emit only the groups assigned to the application. The second is to assign app roles to people in Entra ID and add this line to the issuer entry under `auth.issuers` in the server's settings file:

```yaml
groups_claim: roles
```

The server then reads app roles in place of groups.